An identity engineer was rolling out Claude Desktop with Vertex AI sign-in through the company's identity provider. The provider rejected one of the scopes involved, `offline_access`, and he needed the app to work with the provider as it stood.

Claude Desktop v1.17377.1 (2026-06-30) covered this case for third-party (3P) deployments. It added an optional subfield, `omitOfflineAccess`, to the `inferenceVertexWorkforceOidc` configuration. The subfield was meant to be enabled when an identity provider rejects the `offline_access` scope, which was exactly his situation.

Enabling it came with a trade-off. The app no longer refreshed the sign-in silently; it prompted the user to sign in each time the identity provider token expired. The engineer enabled `omitOfflineAccess` inside `inferenceVertexWorkforceOidc` and told staff to expect a sign-in prompt at every token expiry.